**Stale `agent_state.json` and immediate `agent-complete` on re-run**

A stale `agent_state.json`, left on EFS by an earlier session with `desired_state: "pause"`, made re-runs of the long-horizon coding agent demo end in about 7 seconds. LEARNINGS.md in anthropics/riv2025-long-horizon-coding-agent-demo (archived) gives the sequence. The `claude_code.py` subprocess found the old state, entered `_handle_pause_mode()` and blocked. The outer loop in `bedrock_entrypoint.py` read "pause" after its 5-second startup delay and called `release_github_issue()`, which marked the GitHub issue `agent-complete`.